A bare `Not found` message on a Claude Compliance API 404, one that names no resource, means the request did not authenticate or the path does not exist. Any endpoint can return it, list endpoints included. The Security posture endpoint, `GET /v1/compliance/organizations/{organization_id}/security_posture`, is the exception: there the bare message does not mean that the request failed to authenticate.